Lowering effort and adding subagents are two ways to cut the cost of Claude Opus 5.5, and Anthropic compared both with Claude Opus 5.5 alone at `medium` on 134 coding tasks in Claude Managed Agents (October 2026). Setting effort to `low` saved 62% and lost 9.1 percentage points of passes. Claude Haiku 5.5 subagents saved 30% to 32% and lost 3.3 to 4.2 points. The `low` comparison was added after the runs. Anthropic paired differences by task within each run and computed 95% bootstrap intervals over the 134 tasks.